**A long report cut short by the API rather than by a token limit**

An application requests a lengthy report with Resumable Messages (beta) enabled on the Claude Messages API, and the API ends the request at or before its server timeout. What comes back contains complete content blocks only, so the report should not be presented as finished. The application then looks at `stop_details.resumption`. A `type` of `available` means that the token in that object can resume the turn. The `stop_reason` value that identifies this situation is `server_timeout`.